Stepping through a slow call in the debugger, a developer on a sheet-music cataloguing app notices stack frames from a library called `httpx2`. She expected `httpx`, and she wonders whether something strange slipped into the environment and which timeout class the Claude API client now wants.

Nothing is wrong. Since version 1.0, the `anthropic` Python package is built on `httpx2`, not `httpx`. The SDK's own timeout class follows from that: `anthropic.Timeout` is `httpx2.Timeout`. She can set her limits through the SDK's name for it without importing any HTTP library:

```python
import anthropic

client = anthropic.Anthropic(
    timeout=anthropic.Timeout(60.0, read=5.0, write=10.0, connect=2.0),
)
```

The similar names do not make the two libraries interchangeable. On `anthropic` 1.0 or later, an object from the `httpx` package, such as `httpx.Timeout`, is rejected or fails at request time.